An instructional designer has a teacher guide saying which mistake leads to which wrong option. She wants a procedure for confirming each claim, including for the open-ended question at the end.

Gate B of Anthropic's k12-check-for-understanding skill supplies one. For each row of the interpretation guide, Claude is told to apply the error the row names to the question's computed quantities and state which choice results.

If the error produces that row's own choice, the row passes. If it produces a different choice, the row fails. Claude fixes whichever is mistaken, the choice or the row's claim, and then checks the row it lands on instead. If the error can't be applied to this stem, the distractor (intended wrong choice) is unreachable and is replaced with one the stem can produce.

Constructed-response items have no distractors, so each response type the guide names must be one a student could produce.